A `POST` form, not a plain link, is the required starting point when a logged-in user adds Sign in with Claude (beta). Three rules govern it:

- Your cross-site request forgery (CSRF) protection covers it, using a token tied to the session.
- It redirects with status 302 or 303. Status 307 is ruled out because it sends the form's contents on.
- If your Content Security Policy has a `form-action` directive, `https://auth.claude.com` is added to that directive.